**Does playbook-monitor in the Commercial Legal plugin just run on a weekly timer, the way deal-debrief and renewal-watcher do?**

No. Those two agents run weekly by default, but the Commercial Legal listing in the Claude marketplace describes playbook-monitor as a data-triggered agent. It watches the deviation log. When a clause position has been deviated from enough times to suggest that the playbook is out of step with practice, playbook-monitor proposes playbook updates. The trigger is the accumulation of deviations from a given clause position, and what the agent produces is a proposal to update the playbook.